The event companion app is the fourth scenario in the Flutter guide of the Video SDK skill in the Zoom plugin, a Claude plugin stored in Anthropic's `knowledge-work-plugins` repository. It is a lightweight mobile client for live events. The app uses live stream/session status and quality telemetry to adapt the user experience (UX).